**Mid-conversation system messages are stable, so I figured adding and removing tools that way needs no header either. Is that so?**

Tool changes are a separate case. Mid-conversation tool changes, which switch Claude's available tools between turns through `tool_addition` and `tool_removal` blocks, are in beta. They run on the same models as mid-conversation system messages (for example `claude-opus-5-6`), but you must send one of two beta headers: `inline-tools-2026-09-15` or `mid-conversation-tool-changes-2026-07-01`.

When your platform accepts both, send `inline-tools-2026-09-15`. In the Python SDK, pass it through the `betas` argument of `client.beta.messages.create`:

```python
betas=["inline-tools-2026-09-15"]
```